**Plugin's in a subfolder. Relative path or `git-subdir` for my Claude Code marketplace?**

It depends on which repository holds the subfolder. For a plugin in a subdirectory of the marketplace repository itself, write the entry's `source` as a relative path, which resolves from the marketplace root:

```json
{ "name": "formatter", "source": "./plugins/formatter" }
```

For a subdirectory of some other repository, use a `git-subdir` source object. Its fields are `url`, `path`, `ref`, and `sha`, and Claude Code fetches that one subdirectory with a sparse checkout. Note that relative paths can't resolve when users add the marketplace through a `url` marketplace source, because Claude Code then fetches only `marketplace.json`. In that setup, give each plugin an object source such as `github` or `git-subdir`.